**Short waits between turns need no longer cache**

If an application on the Claude API waits around 2 minutes between turns, the longer cache lifetime may be money spent for nothing. Writes cost more at the 1-hour duration, enough to predict a difference of roughly 20% in pause-free sessions. Anthropic's triage job on Claude Sonnet 5.5, run with 2-minute pauses, landed close to that: every run was between 21% and 24% cheaper on the 5-minute prompt cache setting than on the 1-hour one.